**I listed my agents in Claude Managed Agents on Amazon Bedrock and I can't find the `system` or `tools` values anywhere in the response. Where did they go?**

A list leaves them out. In the beta Claude Managed Agents API for Amazon Bedrock, `GET /anthropic/v1/agents` returns `BetaManagedAgentsBedrockAgentListItem` objects, and each one carries only a limited set of an agent's fields. The other fields, such as `system`, `tools` and `metadata`, appear when you retrieve the agent by its `id`:

```
GET /anthropic/v1/agents/{agent_id}
```

If you want those fields for a version of the agent that is not the current one, supply `version` along with the `id` when you retrieve it.